Billing at "Can view" and Analytics at "No access" are the settings pictured in the screenshot that accompanies Anthropic's changelog entry on custom roles for Claude Enterprise plans. The two areas carry different values because access is chosen area by area for a role. The screen showing these per-area settings is the custom role's Admin permissions tab.